A penetration-testing vendor finds its whole organization suspended, and the script that fetches Anthropic's flagged-activity reports now has its key rejected. The engineer suspects a broken credential. The vendor is on Enterprise Frontier Safeguards (beta), where those reports are Safety Cases, and the rejection is expected. For as long as an entire organization is suspended, the Safety Cases API (beta, select platforms) refuses its key.

The way to request access again is to contact the Anthropic account team, quoting the Safety Case's ID. If the Safety Case hasn't closed, the vendor should respond to it as well.

Apart from the API, the other response method is a response file written to the bucket that holds the Safety Cases. On Amazon S3, its path is `review-responses/<case_id>.json`.